Right after signing in with `ant auth login --profile webhooks --scope "org:admin"`, an admin at a drone-mapping company tries her everyday `ant` CLI commands and finds they no longer work. She had copied the line to set up organization webhooks for her Claude Console organization and considers changing it to the familiar `--admin` flag.

The line is right for its purpose. Organization webhooks endpoints accept an `org:admin` token only if it is scoped to the default workspace or to no workspace, and passing `--scope "org:admin"` in place of `--admin` yields a token that isn't scoped to a workspace. The trade-off is what she saw: with only the `org:admin` scope, the profile can't call Claude or run her usual commands. The sign-in also made that profile the active one, so she switches back when finished:

```bash
ant profile activate default
```

That command fits because `default` was her earlier profile.